# The hash at the center of prompt caching

Claude's prompt cache looks entries up by a key: a cryptographic hash of the prompt up to the cache control point, the place where `cache_control` is set. Several practical rules relate to that key and to what is stored with it.

**Who can read an entry.** Only a request with an identical prompt can access it. Matching text is not enough across organizations, because caches are never shared between them. Some platforms add a further boundary and isolate caches by workspace within an organization.

**Where a breakpoint pays off.** If the marked block holds a timestamp or a user's arbitrary input, the prompt up to that point differs on every request. Each call then writes a new entry that is never hit. Setting `cache_control` there is safe, but reads come only when the breakpoint closes a stable prefix and the varying blocks come after it.

**What is held.** The hashes and the KV (key-value) cache representations live in memory only and are not stored at rest. Both automatic and explicit caching are eligible for zero data retention (ZDR), with restrictions applying to Covered Models. Anthropic does not store the raw text of prompts or Claude's responses, except when a model's own data retention requirements apply or where needed to comply with law or combat misuse.

**How an entry ends.** A developer cannot clear it manually. A prefix expires automatically after a minimum of 5 minutes of inactivity. The minimum lifetime is 5 minutes for standard entries and 1 hour for extended ones, and deletion after that point is prompt but not immediate.